**Who is Zencoder, and what kind of developers do they build for?**

Zencoder is a provider of AI agents for software engineering. Andrew Filev founded the company, and Anthropic's customer case study on Zencoder describes a global team of 60+ engineers. Its platform delivers enterprise-grade AI coding agents that integrate directly into developer workflows. The users are professional developers, and they come from both ends of the size range, from small startups to Fortune 500 enterprises. According to the case study, what these developers share is a need for AI assistance to deliver production-quality code rapidly.